**Carbone Skill: how it activates**

The Carbone Skill, the official Carbone templating reference in the Claude plugin marketplace, activates automatically when a user asks about Carbone templates or document generation. Its listing suggests four prompts to try:

- "Create a Carbone DOCX invoice template with line item loops and a total"
- "How do I use conditional formatting in a Carbone XLSX template?"
- "Add date and currency formatters to this Carbone template"
- "Design a Carbone PPTX template that loops over slides with dynamic images."